**Some Managed Agents custom tools start with no prompt: why?**

No approval dialog appears when a custom tool call arrives already permitted. In the Python reference loop for Claude Managed Agents (beta, Python 3.11+, `anthropic` 2.19.0+), such a call goes straight to execution, while a denied call or one that has a result is left alone. A value outside the known set stops the tool from running, and the loop raises `RuntimeError(f"Not running {call.id}: its permission is {state}")`. For a call with no recorded confirmation or result yet, the field behind these outcomes is `evaluated_permission` on the `agent.custom_tool_use` event.